A developer maintains a coding helper inside an internal build dashboard. After switching to Claude Fable 5.1, she notices that an ordinary programming request occasionally comes back without the expected code. Her handler assumes every response contains an answer, so the panel shows nothing useful.

The field to inspect is `stop_reason`, which the Claude API returns to say why a response ended. Claude Fable 5.1 runs safety classifiers, and a response can end like this:

```text
stop_reason: "refusal"
```

This value can appear even when the request is harmless. A benign coding request that gets refused is a safeguard false positive, a known symptom on Claude Fable 5.1. Her handler should therefore check `stop_reason` for `"refusal"` and treat that outcome as its own case. When refusals land on plainly benign coding work, the problem to work on is reducing safeguard false positives.